**Do I still need a multi-request loop for long outputs?**

*I remember examples setting `max_tokens=4096` and stitching replies together. I'm about to build a stitching layer for a document generator. Is it necessary?*

Usually it is not. The current Claude models, which are Claude Opus 5.5, Claude Sonnet 5.5, Claude Fable 5.1 and Claude Haiku 5.5, accept much larger `max_tokens` values on the Claude API, up to 128K output tokens. One request is therefore normally enough for a long response. The `max_tokens` parameter caps the length of a single reply, so set it high enough for your documents.

A reply can still hit the cap, which shows up as a `stop_reason` of `max_tokens`. In that case, follow with a user turn such as "Continue exactly where you left off." Ending the request with an assistant message returns a 400 on these models.